# Worked Example: A Monthly Bill on Claude Fable 5

A team uses Claude Fable 5 with prompt caching, where content is written to a cache and later read back at a lower price. MTok means one million tokens.

| Item | Volume | Claude Fable 5 rate | Cost |
| :--- | :--- | :--- | :--- |
| Uncached input | 20 MTok | $10 / MTok | $200 |
| Output | 4 MTok | $50 / MTok | $200 |
| 5-minute cache writes | 2 MTok | $12.50 / MTok | $25 |
| Cache reads | 100 MTok | $1 / MTok | $100 |

The month totals $525. With 1-hour cache writes, priced at $20 / MTok on Claude Fable 5, the write line would be $40. The Batch API discounts input and output by 50%, so batching the uncached input and the output would bring those two lines from $400 to $200.

## Repricing on Claude Fable 5.2

Claude Fable 5.2 charges $8 for input and $40 for output per MTok, which makes each of those lines $160.

Cache reads need their own calculation, because the rate depends on the model:

- Claude Fable 5.2, Claude Mythos 5.2, Claude Fable 5.1 and Claude Mythos 5.1 charge 2.5% of base input.
- Claude Opus 5.6, Claude Opus 5.5, Claude Sonnet 5.6 and Claude Sonnet 5.5 charge 5%.
- Other models, Claude Fable 5 among them, charge 10%.

For Claude Fable 5.2, 2.5% of $8 is $0.20 / MTok, so 100 MTok of reads costs $20. Leaving cache writes aside, the bill falls from $500 to $340.

Both models offer 1M context, 128K max output, always-on adaptive thinking and default effort `high`. Claude Fable 5.2 also moves the reliable knowledge cutoff from January 2026 to June 2026.